**Q: I'm writing an architecture summary and labeled one of the example remote MCP servers from the Claude Platform docs as an "Anthropic service." My reviewer flagged it. Why?**

Your reviewer is right, and the label should change to "third-party service." The remote MCP servers that appear as examples in Anthropic's Claude Platform documentation were designed to work with the Claude API, but Anthropic does not own them, operate them or endorse them. Appearing among the examples is therefore not a recommendation. The Anthropic piece in your design is the MCP connector API, which Claude API developers use to reach those servers. For the server itself, review its security practices and terms, and connect only if you trust it.